`read:compliance_activities` is the Compliance API scope that lets a key read the Activity Feed, the list of an organization's activity events. Any key carrying it can make the cURL call below, which requests `/v1/compliance/activities` with `limit=1` and returns the organization's most recent event. The key is read from the `ANTHROPIC_COMPLIANCE_ACCESS_KEY` environment variable.

```bash
curl --fail-with-body -sS \
  "https://api.anthropic.com/v1/compliance/activities?limit=1" \
  -H "x-api-key: $ANTHROPIC_COMPLIANCE_ACCESS_KEY" \
  -H "anthropic-version: 2026-10-21"
```